Among its test fixtures, the anthropics/oncall-kit repository on GitHub keeps a brief postmortem built entirely from made-up sample data. In three sentences it tells of a skipped canary, a gate that was fixed along with an added canary-required check, and an owner called Kai whose work release-eng reviewed. None of this records a real event or real people, and the document says so by carrying the word FICTIONAL in its title. This sample covers the invented incident INC-2037 and lives at `test-fixtures/corpus/postmortems/PM-INC-2037.md` in the On-Call Kit.